**Constructor arguments for `BetaRunnableTool` in PHP?**

Two named arguments: `definition` and `run`. The class is `Anthropic\Lib\Tools\BetaRunnableTool`, used with the beta tool runner in the Anthropic PHP SDK.

`definition` is an array describing the tool to Claude, with the keys `name`, `description` and `input_schema`. The `input_schema` entry holds `type`, `properties` and `required`. `run` is the closure that executes when Claude calls the tool; it receives the input as an array.

```php
use Anthropic\Lib\Tools\BetaRunnableTool;

$shout = new BetaRunnableTool(
    definition: [
        'name' => 'shout',
        'description' => 'Convert text to upper case.',
        'input_schema' => [
            'type' => 'object',
            'properties' => [
                'text' => ['type' => 'string', 'description' => 'Text to convert'],
            ],
            'required' => ['text'],
        ],
    ],
    run: fn (array $input): string => strtoupper($input['text']),
);
```